**Bondery for Claude: an overview**

Bondery is a plugin in the Claude marketplace, listed at claude.com/marketplace/plugins/bondery. Its listing calls it "a personal relationship manager (PRM) for the people who matter" and names four purposes: briefing yourself before a meeting, getting to know someone, saving a conversation and knowing who to reach out to.

The plugin has two kinds of parts. One is a Bondery connection to api.usebondery.com. The other is a set of six skills, each a named task that the plugin handles: catch-up, get-to-know, onboarding, reach-out, remember and share-person.

Five of the six skills carry an access label. The catch-up, get-to-know and reach-out skills are read only. The remember and share-person skills need Full access. The labels follow the work each skill does, since the read-only group briefs, researches and lists, while remember saves records and share-person sends email.

The remaining skill, onboarding, serves as the introduction. It presents Bondery and the skills a person can use, and it is meant to run at two moments: after install, and when the user asks what Bondery is or what it can do.